In-memory processing, done per call with no storage after the response, is how Anthropic's servers treat the tool definitions in a request when Claude searches them. A feature review would record two statuses for this server-side search. Under zero data retention the entry is eligible, subject to restrictions for Covered Models. Under HIPAA the entry is not eligible. These statuses apply to Claude API `/v1/messages` requests that use the `tool_search` tool, known as the tool search tool.